**Planning exercise: automating new-hire setup on Claude Platform**

*Scenario.* A company with a Claude Console organization wants a job that prepares for each new engineer. The job invites the person to the organization and manages the workspaces and Developer API keys (the keys that call Claude) that the team uses. The draft plan stores one Console Admin API key and runs every step with it. A second business unit uses Claude Platform on AWS and hopes to share that key. What needs to change?

*Analysis.* All of these objects fall under the Admin API, which a Console Admin API key can call to manage members, invites, workspaces, and Developer API keys. The draft misses one exception. Inviting a member is a sensitive action, and by default sensitive actions can be performed only with an access token that has the `org:admin` scope. Under the default, the invitation step can't run on the key.

Switching that step to a token changes two things about the job. The token is short-lived, unlike the key, which is a stored secret. The token also acts as a person or a service account, whereas the key is the organization's and belongs to no individual. The team has to decide which identity the job will act as.

The shared-key idea fails for a separate reason. Claude Platform on AWS uses that platform's credentials instead of an Admin API key, and the same holds for Claude Models on Google Cloud (Anthropic managed).

*Revised plan.* Invitations go out under an `org:admin` token. The AWS unit authenticates with its own platform credentials.